# Worked example: a sequence of computer toolset actions in the Claude Messages API

This example follows five `tool_use` blocks from the computer toolset of the Claude Messages API. Each block has `toolset_name: "computer"` and a `name` that identifies the action. The JSON below leaves out the `caller` field, and the ids and values are illustrative.

**Step 1: `screenshot`.** A `ComputerScreenshotToolUseBlock`, with `name: "screenshot"`, takes a screenshot of the screen.

**Step 2: `triple_click`.** `ComputerTripleClickInput` clicks the left mouse button three times at a given (x, y) pixel coordinate. When `coordinate` is omitted, the triple-click lands at the current cursor position.

**Step 3: `type`.** `ComputerTypeInput` has a `text` field, and that string is typed on the keyboard.

```json
{
  "type": "tool_use",
  "id": "example_3",
  "name": "type",
  "toolset_name": "computer",
  "input": { "text": "quarterly report" }
}
```

**Step 4: `wait`.** `ComputerWaitInput` pauses for a `duration` counted in seconds. The largest allowed value is 300.

```json
{
  "type": "tool_use",
  "id": "example_4",
  "name": "wait",
  "toolset_name": "computer",
  "input": { "duration": 2 }
}
```

**Step 5: `zoom`.** This action captures a rectangular region. Its `region` array must hold four numbers, no more and no fewer, read as (x0, y0, x1, y1). They are positions in the full-screenshot space rather than physical display pixels.

```json
{
  "type": "tool_use",
  "id": "example_5",
  "name": "zoom",
  "toolset_name": "computer",
  "input": { "region": [40, 80, 520, 160] }
}
```